A tester at a chess-coaching platform worries that joining a read-only reviewers group will take away her ability to sign off on security items, which she gets from another group's role.

It will not. When more than one source of access fits a member, the claude.ai Security posture page applies the first match in this order:

1. **Owner**, **Primary owner**, or a custom role with **Owner access**: see, attest, clear, and turn the page off and on.
2. **Can manage**: see, attest, and clear.
3. **Can view**: see only.

With **Can manage** from one custom role and **Can view** from another, she falls under **Can manage** and keeps attesting and clearing. The same order means that adding **Can view** is not a way to restrict someone who already matches a higher entry. Custom roles count only for members whose role type is **Custom**.